Has the body already been consumed by the time your `await` finishes? In the Anthropic TypeScript SDK, the answer depends on which raw-response method you chained onto the call. If the body was read and parsed into `data` before the promise resolved, the method was `.withResponse()`. That method skips the reading only for file downloads and `stream: true` requests, where `data` is the unread `Response` or stream. If the promise resolved right after a successful response's headers arrived and the body is untouched, the method was `.asResponse()`.